**Q: Beyond `userPrompts`, what do the other `otlpContentCapture` categories in Claude Desktop on 3P give me?**

There are four more, each adding a different kind of content to the OpenTelemetry export of Claude Desktop on third-party (3P):

* `assistantResponses` captures model response text, up to the content length limit.
* `toolDetails` captures the input arguments passed to tools, such as a web-search query string.
* `toolContent` captures what tools output, up to the content length limit, and it requires traces.
* `rawApiBodies` captures inference request and response bodies, up to the content length limit.

With `rawApiBodies`, Claude Code always redacts Claude's extended-thinking content, so you won't find that text in the bodies.